**`/steward` needs the pull request and its branch**

`/steward` starts a watch, Claude's ongoing work on a pull request that's already open, from a Claude Code session. It doesn't open a pull request on GitHub, so no watch starts for a branch that has none; `/ship` is the command to type in that case. A watch also fails to start when the pull request's branch isn't checked out in the session. Check that branch out, then try again.